Where do you shut off an old secret that a database restore brought back? At the issuing service. A backup of self-hosted Claude Managed Agents captures the secrets in use at that time, and a server running on the restored database can use them right at startup. Go through the changes made since the backup, and for each vault credential that was swapped for a new one or deleted, have its issuer revoke the outdated version.